A business analyst discovers that nobody in her organization can fully explain the rules behind its records, and each office tells her something different. Syracuse University met this when connecting Claude to its data. Anthropic's case study says building the university's Claude-based agentic platform was the straightforward part and getting the data ready was not, because few people fully understand the data relationships and rules accumulated over decades. Andrew Joncas, Assistant Vice President of Enterprise Data and AI, said the groups involved had never been asked to define the university through its data and processes before. His team recorded departmental meetings where staff debated the rules governing their own data, then fed the transcripts into Claude so it could learn the governing logic.